**Trying candidates instead of looking up a version**

A verifier holds two served Access Transparency events, one with a string `user_profile_id` and one without. For the first it builds a `0x02` entry alone, because only that version has the field. For the second it builds both `0x01` and `0x02` entries. One matching leaf hash per inclusion proof is enough. Candidates are limited to versions that cover all of the event's string-valued optional fields. This procedure in the beta transparency log (Claude Compliance API) removes any need to know the version, which the Activity Feed and proof endpoints never state and which appears only in an entry bundle's raw leaf bytes.